**Chunk retrieval in a RAG pipeline**

Chunk retrieval is the step in a RAG (retrieval-augmented generation) pipeline that follows chunking, which is the breaking of a document into smaller pieces of text. Its job is to work out which of those chunks are most relevant to the question a user has asked. For developers building RAG with the Claude API, this is essentially a search problem: look through every text chunk and identify the ones that relate to what the user wants to know.